Starting inference, running a tool call and storing an uploaded file can each be held for an allow or deny verdict from a Claude Enterprise organization's AI security server. Inference hooks give each of these moments its own event. The hold before inference comes once per governed request and is named `prompt`. The hold before any tool call in Claude's response runs depends on **Validate tool calls** being on and is named `tool_call`. The hold before a covered file is stored, part of the beta file checks, depends on **Check files** being on and is named `file`.